**Q: Odd one. A cloud session shows up when I list remote sessions in the Compliance API, but its messages aren't found. How can both be true?**

Check its `status` in that list. A remote (cloud) session that is still `pending` has no transcript yet, so `GET /v1/compliance/apps/sessions/remote/{session_id}/messages` returns 404 `Remote session not found.` until the session starts. Retry after the session leaves `pending`.

Don't treat every instance of the message as temporary, though. The same text appears when the `cse_...` session does not exist, when it has been deleted, and when it belongs to an organization your key cannot read. A session that has dropped out of `GET /v1/compliance/apps/sessions/remote` was deleted, and its transcript is not retrievable.